Null, boolean, number and string values in JSON each have a direct Java counterpart, and one method of the Anthropic Java SDK handles all four when code for the Claude API needs them as JSON. Hand it `42` and the result is a number; hand it `"Hello World!"` and the result is a string, while `true` and `null` give a boolean and a null. That method is `from(...)` on `com.anthropic.core.JsonValue`, the most straightforward way of creating a `JsonValue`.

```java
JsonValue numberValue = JsonValue.from(42);
JsonValue stringValue = JsonValue.from("Hello World!");
JsonValue booleanValue = JsonValue.from(true);
JsonValue nullValue = JsonValue.from(null);
```